Once a possibly breached tunnel stack has been stopped, agents and requests may still point at the MCP servers behind it. The operator takes those servers out of every Managed Agent session using them and leaves their URLs out of `mcp_servers` in Messages API requests. In the breach response for MCP tunnels on Claude Platform, a research preview feature, this step is called detaching the upstream MCP servers, and it comes before archiving the tunnel.